The **Slash commands** list in the Code tab of Claude Desktop, opened by typing `/` or through the **+** button, draws on four kinds of entries: built-in commands, your custom skills, project skills from your codebase, and skills from any installed plugins. Selecting an entry places it in the input field, where it appears highlighted. You then type your task after it and send the message as usual.